**Claude Opus 5 and personal connector tasks on Enterprise**

Claude Opus 5 is the model on which Claude Tag runs its checks for tasks that use a member's personal connectors, their own claude.ai tools, in Slack. On the Enterprise plan it must stay turned on under **Model access** on the organization's **Models** page (`claude.ai/admin-settings/models`), which an Owner or Admin can edit. If Claude Opus 5 is turned off for the organization, Claude declines tasks that need personal connectors, whichever model the thread runs on. Other channel work continues.